A venture associate asked for a competitor scan on a startup's drug without saying which disease to focus on. She now wonders whether the disease in the results was her input or a choice made during the run.

The asset-comps skill in Anthropic's anthropics/life-sciences repository answers this in `enumeration.json`, its Phase 1 file. The file has four top-level parts: `subject_asset`, `competitors`, `threat_summary` (drug names grouped under `level_1` through `level_4`) and `anomaly_flags`.

The `subject_asset` part describes the drug being analysed: name, company, indication, target, mechanism, stage with region, key data, company-stated timeline and sources. Two of its fields carry special wording:

```json
"indication": "[the indication; add (assumed) only if the run chose it]",
"stated_timeline": "[company-stated milestones, or Not publicly available]",
```

If she sees "(assumed)" beside the indication, the run picked it. The marker is added only in that case.